`/escalation-flagger` is a skill in the Commercial Legal plugin for Claude Cowork. Given a contract issue, it routes the issue to the right approver and drafts the ask, the request that the approver receives. The routing follows the escalation matrix in the team's practice profile, so the approver it selects comes from the team's own rules. It sits in the plugin alongside `/review` and `/cold-start-interview`.